Figuring out which skills stand between you and a desired job, how long closing those gaps might take, whom to reach out to and what to do first is the work of a career plan. One way to get such a plan is to hand three things to Claude: your resume, a description of your goals, and URLs for the postings you want. After measuring the resume against each role, Claude maps the gaps, timelines, contacts and concrete next actions.